**Losing the Claude Console from a home network**

A developer working from home or on a mobile connection may find the Claude Console and covered Claude API endpoints unreachable, because such addresses can change without notice and the new one is unlisted. The same happens to any network that an organization admin did not enter before saving. Preparation means gathering every network's outbound public addresses or ranges, IPv6 as well as IPv4, ahead of time. The setting responsible is IP allowlisting (beta), which rejects unlisted addresses across the entire organization.